Under interleaved thinking, a tool result may be followed by reasoning, and the choice belongs to Claude. Interleaved thinking is the Claude Platform feature for thinking between tool calls, and it is included in adaptive thinking. Because of that, a model using adaptive thinking, such as Claude Sonnet 5.5, determines for itself when a result needs more thought. Claude often skips the thinking when its next call is obvious.